**When a short tail of messages isn't enough**

A fleet-maintenance assistant trims its history at each summary: it keeps the summary plus the last three messages and throws away the rest. That worked until remote engine diagnostics became async tools, whose calls can return several `tool_result` blocks over time.

With threshold compaction on the Claude API (beta `compact-2026-01-12`), this pattern needs two questions answered at every `compaction` block before the list is replaced:

- Was a call still running at the block, with its latest earlier `tool_result` showing `status: "running"`?
- Does one of the last three messages hold a `tool_result` for a call made before them?

A yes to either means the calls need the original messages. The assistant keeps its list, appends the response, and continues the request. It detects compaction by finding the block in the response, not by reading `stop_reason`.